**Q: Camera or mic permission changes in the Zoom Video SDK for Web: which event, which values?**

The event is `device-permission-change`, and its payload has two fields. The `name` field identifies the device and is either 'microphone' or 'camera'. The `state` field gives the permission and is one of 'granted', 'denied' or 'prompt'. Hardware being plugged in or removed is reported by a different event, `device-change`. The event-handling guide in the Zoom plugin for Claude logs both fields whenever a permission changes:

```javascript
client.on('device-permission-change', (payload) => {
  const { name, state } = payload;
  // name: 'microphone' | 'camera'
  // state: 'granted' | 'denied' | 'prompt'
  console.log(`${name} permission: ${state}`);
});
```